The last `text` block of a Claude API response holds the structured JSON when `stop_reason` is `"end_turn"`. Look values up by key, since their order can vary. The Python and TypeScript `messages.parse()` method reads the first `text` block, so a request that uses server tools should go through `messages.create()` and pick the block itself, as this Python code does:

```python
import json

if response.stop_reason == "end_turn":
    texts = [b for b in response.content if b.type == "text"]
    data = json.loads(texts[-1].text)
    title = data["title"]
```